**Q: Bit of a mess here. I signed up for a paid Claude plan with an old email address, I can't get into that inbox anymore, and now I can't log in to Claude. How do I cancel and ask for my money back?**

Contact the Claude Support team from a different email address, one that you can use, and put the address tied to the locked-out Claude account in the cc field. Then write back stating that you want to cancel the paid plan and request a refund, so the team can assist. This route is for anyone unable to log in to the account associated with the payment. Payments stay non-refundable unless Anthropic's Consumer Terms of Service or the law provide otherwise.